A `system.message` event adds system-level context to a Claude Managed Agents (beta) session that has already been created. The developer sends it between turns of the conversation. Its effect is additive: the new context is appended, while the `system` field that the session was configured with stays fixed for the session's lifetime. A session that needs an entirely different system prompt from its agent's gets one at creation, using the `agent_with_overrides` form of the `agent` field.